Two paragraphs of system prompt text help Claude Sonnet 5.5 carry agentic coding work through at `low` or `medium` effort with the effort level unchanged:

```text
Keep working until everything the user asked for is done, and only stop to ask when you can't go on without the user or before a risky step.

When the work the user asked for is done and checked, stop and report. Don't add features, tests, files, docs, or refactors that weren't asked for. If you think one would help, mention it at the end instead of doing it.
```

Because more work gets completed, sessions at those levels last longer and cost more. The text is no substitute for your own rules on risky or irreversible actions, which must remain in the system prompt.